Supported models for Claude Managed Agents workload authorization grants (agent-identity JWTs, in beta on the Claude API by request) number twenty, in five families:

- Fable: `claude-fable-5-2`, `claude-fable-5-1`, `claude-fable-5`
- Mythos: `claude-mythos-5-2`, `claude-mythos-5-1`, `claude-mythos-5`, `claude-mythos-preview`
- Opus: `claude-opus-5-6`, `claude-opus-5-5`, `claude-opus-5`, `claude-opus-4-8`, `claude-opus-4-7`, `claude-opus-4-6`, `claude-opus-4-5-20251101`
- Sonnet: `claude-sonnet-5-6`, `claude-sonnet-5-5`, `claude-sonnet-5`, `claude-sonnet-4-6`
- Haiku: `claude-haiku-5-5`, `claude-haiku-4-5-20251001`